`storage_not_approved` is an error that an Enterprise Frontier Safeguards (EFS) request can return on Claude Models on Google Cloud (Google managed), where EFS is in beta. It calls for a check of the user profile, the record that identifies the end customer a platform is serving. Confirm that the request names an active profile. Keep in mind that a new profile can take a minute or more to reach Google Cloud.